The Claude Team plan for scientists is a discounted Anthropic plan that includes access to Claude Science. It is available to active scientists at academic and nonprofit research institutions around the world, and eligibility is verified through the group's principal investigator. Anthropic directs for-profit companies, contract research organizations and industry R&D teams to its Team and Enterprise plans instead.